# Worked example: reviewing a changing budget sheet with Claude and Google Drive

Priya has connected Google Drive to Claude and wants help with a Google Sheet named "Q3 budget" that has three tabs.

**Attaching the file.** In a conversation she selects **+** at the lower left of the message box, then **Connectors**, then **Add from Google Drive**. She searches for "Q3 budget", picks it, and sends her question about which lines are over plan. If her menu had no **Connectors** row, she would select **Plugins**, **Files**, and **Add from Google Drive** if listed, using **Search plugins** for the file name when the list offers no search box.

**What Claude receives.** A file added to a chat or project arrives as a text version. Her Sheet is converted to CSV with every tab included, so all three tabs are there. A Google Doc would have become Markdown without its images, and a Slides file plain text. Her Sheet is under Google's export cap of about 10 MB for Docs, Sheets, and Slides. A file over the cap would have given Claude only its name and details.

**After an edit.** A colleague updates two rows in Drive. The attachment doesn't reflect this, because Claude is working from a copy made when Priya picked the file. She has two remedies: add the Sheet again in a later message, or turn the Google Drive connector on in the conversation and ask Claude to read the file from Drive. She chooses the second.

**Reading the comments.** Her colleague also left comments. To have Claude read comments in a Google Doc, Sheet, or Slides file, she asks about them in her message: "What do the comments on the Q3 budget say?"